A message thread created from a `compaction` block in the Claude API (beta threshold compaction, `compact_20260112` edit) keeps no record of async tool calls that were still running. It can't accept their later results, even when you add the call's turns after the block. Keeping the messages before the block doesn't help on a thread: if the block has a summary, the API serves that create request but doesn't store it as a thread, and the response gives no sign of this. Each continue request after it returns a 404 error.